A wrong issuer, a token that lives too long, a wrong audience and a rule matching a missing claim are the usual Azure-side reasons that Anthropic rejects a Microsoft Entra token during Workload Identity Federation. All of them surface from the Claude API as the same opaque `401` `authentication_error`, with only `Authentication failed` as its message. Decoding the Entra token lets you compare its claims against your configuration. For the actual deny reason, open the Claude Console's authentication history page (`platform.claude.com/keys/workload-identity?tab=history`).